# Deciding how plugin updates reach Anthropic's directory

A plugin submitted through the developer portal at claude.ai/directory/manage keeps receiving new versions from its GitHub repository. Two choices in the submission control how that happens.

## Which branch or tag should the directory follow?

The optional **Branch or tag** field on the **Source** step sets what the portal calls the tracked branch or tag.

- **Leave it empty** if releases land on the repository's default branch, which the directory then follows.
- **Name a branch** if releases come from somewhere other than the default branch.
- **Name a tag** if you want the directory held at one commit. A tag stays on its commit until you change the tag.

## Webhook or schedule?

On **Review and submit**, the setting **How new versions reach the directory** has two options, **GitHub push webhook** (preselected) and **Scheduled check only**. Whichever you pick, the directory also looks at the tracked branch or tag for new commits on a schedule.

Your GitHub permissions matter here, because setting up the webhook requires admin access to the repository. With the default kept, the **Plugin submitted for review** page offers **Set up push updates**. The setup can also wait: open the plugin from **Submissions**, go to the **Settings** tab, and select **Set up** under **Updates**.

## What counts as an update?

Listing text travels with the code. The directory reads listing details from `plugin.json` and the README, and a listed plugin's name and short description follow the version that's live. Renaming a listed plugin or rewording its short description therefore means editing `plugin.json` or the README and publishing a new version.